Marcus contracts for several clients and has both a personal Claude subscription and a client's API credentials. After a day of paying extra for quicker replies in Claude Code, he can't tell which account took the charge.

Those quicker replies came from fast mode, the higher-priced speed setting toggled with `/fast`. Where its spend appears depends on how you signed in, so the first step is to check:

```
/status
```

A `Login method` row, with a value such as `Claude Max account`, means that Marcus signed in with a Claude subscription, where fast mode is paid from usage credits. An `API key` row means that his requests bill to a Claude Console organization, which pays for fast mode along with the rest of its API usage. The row tells him whose records to look in.